`ELBSecurityPolicy-TLS13-1-2-2021-06` is the TLS policy that the Claude apps gateway AWS Terraform module pins on its Application Load Balancer (ALB) listener. The policy excludes TLS 1.0 and TLS 1.1. The module lives at `examples/gateway/aws/terraform` in the anthropics/claude-code repository and runs the gateway as an ECS Fargate service behind an internal ALB, and its README lists the pin among the guard rails under the principle "TLS everywhere it terminates".